A Claude Enterprise organization that wants transcripts pushed to it as they happen, without polling the Compliance API, can run an HTTPS server that archives every transcript it receives and answers `allow` each time. The same delivery supports measuring Claude usage as it occurs, known as prompt telemetry. It also supports custom rules applied ahead of inference, for instance permitting only listed models, restricting by project, or controlling use by working hours. Anthropic calls this AI security server through Inference hooks.